An agent that must fetch libraries or clone public code inside a `limited` Claude Managed Agents (beta) sandbox can get an Anthropic-maintained group of registries and code hosts in addition to `allowed_hosts`. The group's membership may change over time. The extra reach has a cost for agents that read untrusted input, because a prompt injection (instructions hidden in content the agent reads) that succeeds could send sandbox files to one of those hosts. The group stays closed until `allow_package_managers`, which defaults to `false`, is set to `true`. C# and Go call it `AllowPackageManagers`, and Java and PHP call it `allowPackageManagers`.